**Walking up the tree from an agent turn to the application**

Starting at agent work in a Claude Managed Agents OpenTelemetry trace and moving toward the root, the first parent of a turn that a request started is the API's `SERVER` span for that request. Above it sits the Anthropic SDK's `CLIENT` span, identically named, such as `anthropic.sessions.events.send`. The timeline may show the server span finishing while its child continues, which is normal: the child that can outlast it is `anthropic.session.turn`.